**Connectors and plugins in Claude for Government**

A connector in Claude for Government gives Claude a way to reach another service. Microsoft 365 is one such service, and a system that the agency runs itself is another. A plugin does a different job: it is a package of skills and commands for Claude Desktop, the app where members use Claude. Administrators set up both kinds of extension in the Claude for Government web portal, using the Connectors card for a connector of their own and the Plugins card for plugins.